Managed Agents sessions on Claude Platform on AWS have a limit on autonomous running, meaning time spent with no user events. A session can go at most 6 hours in that state before it needs reauthentication. Sending any user-role event lets it continue. This is one of three ways in which Managed Agents on Claude Platform on AWS differs from the first-party Claude API.